**Q: Do timers in a Claude Code mod survive a reload? I'm worried that reloading my mod leaves the old interval running forever.**

They don't survive. Timers that a Claude Code mod starts for background work stop after the mod's module reloads. That covers both kinds in the mods API: `$.clock.every`, which takes the place of `setInterval`, and `$.clock.after`, which takes the place of `setTimeout`. Both take the delay in milliseconds first.

```javascript
on('session.start', async ($, e, next) => {
  $.clock.every(60_000, async () => {
    $.ui.status('still checking')
  })
  return next(e)
})
```

The once-a-minute timer above keeps firing between turns, and it ends after a module reload. To stop a timer earlier yourself, keep the object that `$.clock.every` or `$.clock.after` returns and call its `cancel()` method.